Auto mode in Claude Code became stricter in version 2.1.345 in two ways. It now ignores approvals that come from the hooks of skills, commands and agents, while hooks in a user's settings and in plugins can still approve. It also checks sandboxed Bash commands like any other command. As a result, `sandbox.autoAllowBashIfSandboxed` no longer approves them in auto mode, and an ask rule covering all of `Bash` asks for them as well.